# Sample notice to staff before blocking Claude Mobile apps

Users get no advance notification when an owner on a Claude Team or Enterprise plan turns on the Mobile app restriction setting, so the organization should tell them first. This sample announces the Block all mobile apps option.

> **Subject: Claude Mobile apps will stop working with your work account**
>
> When you open our organization in a Claude Mobile app, you will see "Not available in this app" in place of the chat. Claude Duet may word it differently, and older app versions may show a generic error. You stay signed in, and your personal account and other organizations remain usable.
>
> **Unsent drafts.** Newer app versions may hide our organization and later remove its saved copy from your phone, including drafts you haven't sent. Nothing is deleted from your account. Older versions don't remove saved data, and an offline phone keeps its copy.
>
> **Where to work.** Claude Desktop and Claude on the web are unaffected, including sign-in from your phone's browser.
>
> **Leftover activity.** Push notifications may still appear, including short previews of Claude's responses and iOS Live Activities. An open voice call runs until it ends, up to about an hour. Dictation and read aloud may occasionally work in Claude for iOS and Android; those features and new voice calls may still work in Claude Duet's mobile apps. Open Claude Code and Cowork screens can keep updating. Most stop within an hour, though some older versions put no time limit on an open Claude Code session. Older Claude for iOS versions may still open files and images already on screen.

For Block unmanaged apps, add that some web content inside Claude for iOS, such as artifacts, may still open.